**Claude Whiteboards, Sheets, and Data: platforms and requirements**

Claude Whiteboards (a shared brainstorming board), Claude Sheets (a spreadsheet Claude builds and edits with the user), and Claude Data (formerly Claude Dashboards) work on web, desktop, and mobile. Anthropic's getting-started guidance from November 10, 2026 adds a requirement for one of them: Claude Data needs a data connector, such as a warehouse or CRM.